**Q: How much of my roadmap should an MVP include?**

Only what the smallest, most focused iteration of your idea needs. Anthropic's "The Founder's Playbook: Building an AI-Native Startup" gives the MVP (minimum viable product) stage a first goal: translate a validated problem into a working product that real users will actually use. The guide is explicit that this is not the full version with every roadmap feature. The MVP has to put a real solution in front of real users and generate real evidence of product-market fit, meaning proof that an identifiable group of users values the product enough to return to it, pay for it or tell others about it.